An open-source maintainer has built an agent that works well on her own machine, but she wants it to reach her repositories and the hosting platform where the team's work actually happens.

Recipe 02 of the Claude Agent SDK cookbook in Anthropic's claude-cookbooks repository, "The Observability Agent", shows how to go beyond local capabilities by connecting an agent to external systems through the Model Context Protocol (MCP), making it an active participant in DevOps workflows. It uses two MCP servers. The Git MCP Server offers 13+ tools for repository analysis and version control, and the GitHub MCP Server offers 100+ tools for complete GitHub platform integration. The notebook is `02_The_observability_agent.ipynb`, with companion code in `observability_agent/`. Before starting, she needs a fine-grained GitHub token in `.env` as `GITHUB_TOKEN` and Docker running.